A guide posted in Anthropic's company Slack workspace, explaining how a non-technical employee could install Claude Code, was the starting point for one marketer with no coding background. At the product's launch he could not see what a marketer would use it for, and he had to search Google to learn how to open a terminal. That marketer was Austin Lau of Anthropic's growth marketing team, who until then had not written any code in his life. The guide came from a colleague, and Austin chose to follow its instructions.